**When the synthetic test data notebook applies**

The Claude Cookbook notebook "Generate synthetic test data for your prompt template" (August 16, 2024) proposes having Claude make up values for a prompt template's variables, the `{{double-braced}}` placeholders that get filled in later. It names two situations where this helps. In the first, you have no real-life values to substitute into the template. In the second, real values exist, but privacy reasons mean you are not allowed to test on them.